An engineer at an architecture firm hosts the containers that connect Claude to a drawings index. She is deciding what to back up and whether several teammates can be given Docker access on that machine.

In a Docker Compose deployment of a Claude Enterprise MCP tunnel, the secrets sit in the `data/` directory. It holds the proxy's TLS key and the connect token that the tunnel client presents to Anthropic. It also holds the certificate authority (CA) key, unless the deployment uses the **Your own server certificate** option.

She protects `data/` with the firm's file-permission and encryption-at-rest controls. Access to Docker counts as root access, so each teammate's request is judged on that basis. She keeps an encrypted backup of the directory and renews it after each new CA or token.